While planning a second cluster for Claude's access to preorder tools, a comic book distributor's developer opens the tunnel's page in claude.ai to find where tokens are issued. There is no **Connect tokens** section, although a colleague's notes say to use one.

The missing section is a sign that this is a research preview tunnel. The page for such an MCP tunnel in claude.ai shows a **Beta** badge or **Beta token**, or has no **Connect tokens** section, and any one of these identifies it.

Claude Enterprise lets one tunnel run on several clusters or hosts, each with its own install of the tunnel stack. Anyone who already has a research preview tunnel first reads the "Upgrading from research preview" guidance. The developer does that before choosing replica counts or running the Helm setup for the new cluster.